**Q: With stateless Messages API calls I chose a different JSON schema per request. Same freedom once I use Claude's message threads?**

Not with the thread helper in the SDKs. Message threads are a beta feature (header `message-threads-2026-08-12`) where the server briefly holds the conversation and each later turn uploads only new messages. The SDK helper takes its structured output format at the moment you create it, and no later turn can switch to another format.

Decide on the shape before you build the helper. If a support agent is created with a format for ticket summaries, turn five can't ask for a differently shaped report on that thread. This holds in Python, TypeScript, C#, Go, Java, PHP, and Ruby. Only the way you read the parsed result differs among them.